**Q: Is a five-case dry run really "running the eval"? I'm building an eval of a colleague's Claude-powered app, and she hasn't replied about the scoring criteria yet.**

Yes, it counts. A small pilot makes paid calls, so the rule for the full run applies to it too. Wait for two things first. Open design questions must be closed, and your unsettled rubric (the criteria used to grade outputs) is one of them. The person who owns the eval must also give an explicit OK, and silence is not an OK. The token spend on five cases is the smaller problem. If her last message was "let's refine the rubric" and your next one is "I ran it," you lose her trust faster than you spend tokens.